**Q: Claude Code offered me a suggested prompt. I hit Enter hoping to tweak it, and it sent right away! What did I do wrong?**

You pressed the key that submits. Claude Code 2.0.70, released December 15, 2025, added the Enter key as a way to accept a prompt suggestion and submit it immediately. Tab was kept as the key that accepts the suggestion for editing. For prompt suggestions, then, the two keys do different jobs: press Enter when the suggested prompt is what you want to send as written, and press Tab when you want to change the wording before sending it.